**When Claude Code gained sandboxed bash and a path from web to terminal**

On October 20, 2025, Linux and Mac users of Claude Code got a way to have Claude's bash commands run in a sandbox. People working in Claude Code on the web got a way to bring that work over to the command line on the same date. Both arrived in version 2.0.24: the first was the sandbox mode for the BashTool, and the second was web-to-CLI teleport.